**Doing a cleanup pass on a Claude Opus 4.1 service. It sends headers for interleaved thinking, token-efficient tools, 128k output, and fine-grained tool streaming. What happens to each on Claude Opus 5.6?**

Three get deleted and one gets replaced. For Messages API code moving from Claude Opus 4.1 to Claude Opus 5.6, remove these beta headers:

- `interleaved-thinking-2025-05-14`
- `token-efficient-tools-2025-02-19`
- `output-128k-2025-02-19`

The fourth, `fine-grained-tool-streaming-2025-05-14`, turns into a tool-level setting. Drop the header and put `eager_input_streaming: true` on each user-defined tool that needs fine-grained streaming. That change edits your `tools` definitions, so apply it in new conversations. Applying it in a conversation that is already running might require you to drop the failing blocks.